**Who decides whether a tool call runs in the Agent SDK**

Choosing a tool and permitting it are separate responsibilities in the Claude Agent SDK. The choice belongs to Claude; permission to execute belongs to you. Allow rules and deny rules handle particular tools, and one further setting expresses the level of human oversight you want. That setting is the permission mode, written `permission_mode` in Python and `permissionMode` in TypeScript. The SDK weighs the rules and the active mode together, following a fixed sequence.